**Member privileges and responsibilities (MCP)**

Members of the Model Context Protocol (MCP) project, as defined in SEP-2148 (MCP Contributor Ladder, Final, created 2026-01-15), receive GitHub organization membership with triage rights. They can be assigned to issues and pull requests, use shortcut approval or review commands on PRs such as `/lgtm`, and create PRs in restricted repositories. They appear in the community membership roster and are eligible to become a Working Group Lead or Interest Group Facilitator. In return, Members continue contributing in good faith, stay responsive to assigned issues and PRs, follow the community guidelines and code of conduct, and help onboard new contributors when possible.